Halfway through a lesson on loops, a student asks her programming teacher why anyone should learn this when AI can write the code. Mr. Tanaka says something vague about fundamentals and can see that the class is unconvinced.

He can prepare a stronger reply with "Exploring AI's Impact on Your Curriculum", an exercise in Claude Academy's course on teaching AI Fluency. One of its steps has the educator work with Claude through specific examples of students asking "Why learn XYZ when AI can do it?" and develop compelling, discipline-specific answers.

Mr. Tanaka replaces XYZ with real topics from his classroom, such as loops, debugging, or reading another person's code. He brings each version of the question to Claude, and together they work out an answer rooted in programming as a field.